**A 200 response does not mean the external key passed**

Code that treats every HTTP 200 as a working KMS (key management service) key can miss a failed check. A body such as `{"error": "error", "status": "failure", "type": "external_key_validation"}` can come back with a 200 even though the encrypt/decrypt roundtrip did not succeed. Callers of the Claude API's Validate External Key endpoint, `POST /v1/organizations/external_keys/{external_key_id}/validate`, should inspect `status` for `"success"` or `"failure"` and read `error` on failure.